**Free choice of model and of reasoning blocks**

Some Claude models are able to read thinking blocks produced by Claude Haiku 5.5, so a retry sent to one of them should keep those blocks. More generally, a developer may either preserve or delete prior `thinking` and `redacted_thinking` blocks, and may pick a model outside the permitted fallback list, in one situation. That situation is a retry of a refused request written in your own code and sent with no fallback credit token.